# Code review: disabling SSH sessions in Claude Desktop

**Proposed change.** The goal is to stop Claude Desktop users, who sign in with Claude accounts, from starting SSH sessions, which run Claude Code on a remote machine. The author edits Claude Code's managed settings file to contain the following, and plans to copy it into Desktop's device management policy too:

```json
{
  "sshConfigs": []
}
```

**Comment 1: wrong key.** `sshConfigs` hands users saved connections, each an entry with `id`, `name` and `sshHost`. It doesn't limit where they connect, because users can put their own `sshConfigs` entries in `~/.claude/settings.json`. Host limits come from `sshHostAllowlist`, and an empty array turns SSH sessions off:

```json
{
  "sshHostAllowlist": []
}
```

**Comment 2: incomplete coverage.** The `[]` value has to be set in every managed source, not just in this file.

**Comment 3: the file may be ignored.** Some of our computers also have Claude Code's mobile device management (MDM) policy. If any policy key is set in that MDM policy, Desktop by default ignores the SSH settings keys in the managed settings file. On those computers, set the empty array in the policy.

**Comment 4: drop the copy.** Desktop's device management policy is a different thing from Claude Code's MDM policy. With a Claude account, Desktop ignores `sshConfigs`, `sshHostAllowlist` and `disableDesktopLocalSessions` there, so keep them out of it.